Microsoft Foundry (hosted on Anthropic) and Claude Models on Google Cloud (Anthropic managed) have identical model support for programmatic tool calling, the Messages API feature that lets Claude call your tools from code in a code execution container. Their shared list has 18 models. It equals the Claude API's list with Claude Mythos Preview removed, so Claude Mythos 5.2, Claude Mythos 5.1, and Claude Mythos 5 are all included.